**`user_message_uuid` without `user_message_uuids`**

`user_message_uuid` normally arrives together with the `user_message_uuids` list in the TypeScript Agent SDK; the list requires v0.3.259 or later. A first reply or result that has the single field but no list came from an earlier Claude Code version. In that case, fall back to `user_message_uuid` to match the reply to the message you sent.

```typescript
function answeredUuids(frame: {
  user_message_uuid?: string;
  user_message_uuids?: string[];
}): string[] {
  if (frame.user_message_uuids) return frame.user_message_uuids;
  return frame.user_message_uuid ? [frame.user_message_uuid] : [];
}
```